**I assumed the effort setting only governs how long Claude reasons. So once thinking is off, effort does nothing, correct?**

That's mistaken. Effort still applies to the text and tool calls that Claude produces when thinking is off, so your effort choice continues to matter.

What changes is the start of the turn. On a Messages API request with thinking off, such as Claude Haiku 5.5 with `thinking.type` set to `"disabled"`, Claude begins its answer or its first tool call right away, and the response has no reasoning blocks. Effort also limits the feature itself: Claude Haiku 5.5, Claude Opus 5 and Claude Sonnet 5.5 turn off thinking only at `high` effort or lower. On Claude Sonnet 5.5, which uses `"between_tools"`, progress updates still arrive as thinking blocks.